**SDK-based automatic context compaction keeps input tokens bounded**

SDK-based automatic context compaction, available through `compaction_control` in the Anthropic Python SDK (0.74.1 or later), limits how large an agent's input becomes. According to the November 24, 2025 Claude Cookbook tutorial, input tokens reset after each compaction instead of accumulating to 100k+ as more support tickets are processed. A compaction replaces the conversation history with a summary, so the following request starts small again. The SDK-based approach is useful for older models or for summarizing with a cheaper model. For Opus 4.6 the tutorial recommended server-side compaction.